Checking the size of every request before sending it to Claude adds one extra API call per request, which raises two questions: does the check cost money, and does it eat into the rate limit for sending messages? The answer to both is no. The Claude API's token counting call, `client.messages.count_tokens()`, costs nothing, and counting and sending messages are rate limited separately. Counting does still have a rate limit of its own.